Orientation material and precise records belong in different places when building with the Claude Agent SDK. Detailed files act as "source systems" that the agent consults for exact answers, in the words of the Claude Cookbook's Python chief of staff tutorial from September 12, 2025. Strategy and high-level context, company information and standards, directions to the detailed data, and rules for choosing between summary and detailed numbers go in an "onboarding document", which is the role of CLAUDE.md.